The "Webhook Architecture" guide is a document in the Zoom plugin, a partner-built Claude plugin kept in the GitHub repository anthropics/knowledge-work-plugins. It belongs to the plugin's team-chat skill, at `skills/team-chat/concepts/webhooks.md`. The guide describes itself as a "Complete guide to understanding and implementing Zoom Team Chat webhooks for interactive chatbots." Its topics include webhook events, request structure, signature verification and handler code.